**We create lots of Managed Agents sessions with tweaked prompts and tools. Looking at a create response, how can I tell which agent it came from, and which settings it really runs with?**

Both answers are in the response's `agent` object. When a Claude Managed Agents (beta) session is created with `agent_with_overrides`, the form that replaces parts of an agent's configuration for one session, the returned `agent` object shows the configuration after the overrides were applied. A replaced `system` prompt or `tools` list therefore appears as the session will use it. The object's `id` and `version` fields are different: they keep pointing at the base agent that the session referenced. Read the configuration fields to see effective settings, and read `id` plus `version` to trace the session to its base agent.